Nkechi, a wedding planner, had Claude for iOS make a Home Screen widget that lists her unread client email. She added it to her iPhone, yet it shows no messages.

The widget is waiting for permission. A custom Claude widget that uses a connected app (a connector), location, Claude, or an outside website waits until the user taps "Allow" in the Claude app. Once Nkechi does, the widget can use that access even while the app is closed.

She also wants content from a second app beside the email. Each widget can use one connected app, but a scheduled task can combine content from more. Nkechi is responsible for following the terms of the services her widget uses, including any limits on automated access. Custom widgets are in beta on the Pro, Max, and Ultra plans.